**Q: Do I have to look up an agent's current version number before every session in Claude Managed Agents? I only store the agent ID and always want the newest config.**

No lookup is needed. Pass the ID as a plain string in `agent`, and the session uses the agent's latest version. With the Python SDK:

```python
session = client.beta.sessions.create(
    agent=agent.id,
    environment_id=environment_id,
)
```

Each update that changes an agent creates a new numbered version, and "latest" is resolved when the session is created. Two sessions started from the same string ID can therefore run different configurations if someone updated the agent in between. When that matters, switch to the object form `{"type": "agent", "id": agent.id, "version": agent.version}`, which pins the session to one version.